**`.claude/agent-memory/` in Claude Code**

`.claude/agent-memory/` holds dedicated memory directories for Claude Code subagents. While auto memory is on, a subagent gets one if its frontmatter includes:

```yaml
memory: project
```

Each such subagent reads and writes its own file at `.claude/agent-memory/<agent-name>/MEMORY.md`. This memory is separate from the main session's auto memory (the notes Claude saves across sessions), which is kept in `~/.claude/projects/`.